**I thought "SDK 2.0" was the cutoff for Claude API version `2026-10-21`, but there's no matching number for TypeScript or C#. What am I missing?**

The version number differs by language. API version `2026-10-21` was released on October 21, 2026, and these releases from that day send it by default:

| Client | Version |
|---|---|
| Python SDK | 2.0.0 |
| Go SDK | 2.0.0 |
| Ruby SDK | 2.0.0 |
| TypeScript SDK | 1.0.0 |
| PHP SDK | 1.0.0 |
| Java SDK | 3.0.0 |
| C# SDK | 13.0.0 |
| `ant` CLI | 2.0.0 |

So 2.0.0 is right for Python, Go, Ruby and the `ant` CLI only. Your TypeScript project needs 1.0.0 and your C# project needs 13.0.0.